**Q: I'm turning the Ruby MCP tutorial client into something my teammates will run. What security habits should I follow?**

The Ruby version of the Model Context Protocol (MCP) "Build an MCP client" tutorial names three security practices.

First, store API keys securely in a `.env` file. The Ruby client uses `dotenv` to load environment variables from that file, and it reads `ANTHROPIC_API_KEY` from the environment when it creates the Anthropic client. Second, validate the responses that come back from the MCP server. Third, be cautious with tool permissions. That last point is worth attention because the tutorial client executes every tool call that Claude requests through the server, so consider what the connected server's tools are allowed to do.